**Turn-2 nudge: effect on task performance by workload**

The mid-conversation nudge reminds an executor model to call the advisor tool, the beta Claude API feature for consulting a stronger advisor model. Anthropic's tests of a nudge at turn 2 gave different outcomes by workload. Where the first advisor call normally came at turn 7 or later, the nudge correlated with a 3 to 4 percentage-point drop in task performance. On a browse workload with a baseline call rate of 86 percent, it raised advisor use at no cost to task performance.